**A template for athlete meal plans**

Lena develops software for a sports coaching business. Her app sends each athlete's details to Claude and gets meal plans back, but some plans omit calorie totals and others mix cups with grams.

Quality guidelines, a list of qualities the output should have, address this. Claude Academy's Claude with Amazon Bedrock course shows a prompt that states the task, fills in the athlete's inputs through placeholders, and ends with a numbered list:

```
Generate a one-day meal plan for an athlete that meets their dietary restrictions.

- Height: {prompt_inputs["height"]}
- Weight: {prompt_inputs["weight"]}
- Goal: {prompt_inputs["goal"]}
- Dietary restrictions: {prompt_inputs["restrictions"]}

Guidelines:
1. Include accurate daily calorie amount
2. Show protein, fat, and carb amounts
3. Specify when to eat each meal
4. Use only foods that fit restrictions
5. List all portion sizes in grams
6. Keep budget-friendly if mentioned
```

Lines 1 and 5 target the two gaps Lena noticed.